Someone building a weekend project for fun may wonder whether Anthropic allows personal, individual use of its API. The answer is yes, because hobbyists and other individuals are welcome. Such a person should know which agreement covers the activity before starting. Even when the user is a single person pursuing a hobby, the governing document for the Claude API is Anthropic's Commercial Terms of Service.